Drawing up a staffing chart for a blinded trial, a project manager cannot tell who may reveal a patient's treatment in an emergency, who builds the random assignment list, and who settles authorship.

Guidance for protocol Section 10.5 in the clinical-trial-protocol skill, part of Anthropic's anthropics/healthcare repository, splits these among three roles. The medical monitor, if applicable, holds emergency unblinding authority, oversees safety, reviews serious adverse events and their causality, makes dosing decisions, and evaluates stopping rules if there is no data and safety monitoring board (DSMB). The biostatistician generates the randomization schedule, writes the statistical analysis plan (SAP), reviews and validates the sample size, and performs the analyses, including interim analyses if planned. A steering committee, if applicable, handles protocol design and amendments, study oversight, and publication and authorship decisions. Its members are the principal investigator, sponsor, key opinion leaders (KOLs) and biostatistician.